Midway through preparing a preview of a chipmaker's upcoming results, a junior associate sees a news lookup come back empty. She wonders whether Claude could just check the open internet to fill the gap.

The `earnings-preview-single` skill, from the S&P Global plugin in Anthropic's `anthropics/financial-services` repository, forbids that. It tells Claude not to use `WebSearch`, `WebFetch`, `web_search`, `brave_search`, `google_search` or any generic web search tool, and not to use any browser, URL fetch or web scraping tool. The ban holds even if the Kensho Grounding search is slow, returns no results or is temporarily unavailable, because everything in the report has to trace back to a Kensho `search` call or an S&P Global `kfinance` call.

When Kensho Grounding returns nothing, the skill offers two options: rephrase the query, or note "data not available" in the report. Web search is never the fallback.